A developer who wants Claude Code to catch SAST vulnerabilities, exposed secrets and Infrastructure-as-Code (IaC) misconfigurations in newly written or edited code can install a plugin built for that job. Those three categories are covered by Aikido Security, which is listed in the Claude plugin marketplace and relies on the Aikido MCP server to perform its scans.